**Q: The repo folder is back after the volume was removed, so I'm guessing the platform restored my session's files from a backup. Where are the notes the agent wrote?**

They're gone, and nothing was restored. In self-hosted Claude Managed Agents on Docker Compose, a session that continues without its volume gets new clones of its Git repositories and none of its other files. The repository folder you see is a fresh clone, so it isn't the copy the agent had been editing.

The notes were removed along with the old `/workspace` volume. To hold on to such files in future sessions, have the agent upload them or run `git push`, or lengthen how long idle sessions keep their volume with `CMA_SANDBOX_WORKSPACE_KEEP` in `.env`.